**Q: I'm past the basics of Claude Tag. What does the intro course teach about handing Claude bigger jobs?**

Claude Academy's "Introduction to Claude Tag" course builds up to that in two steps. First comes the part "Run one task well", whose lesson is "Write a request Claude can work with". The focus there is a single task and the request that starts it. Next is the part "Expand Claude's ownership to larger tasks and ongoing work", which has two lessons: "Expand what Claude owns" and "Review your team's habits". So the course moves from phrasing one good request, to giving Claude larger and continuing responsibilities, to looking at your team's habits. The habits lesson is the final one before the course quiz.